Before new single-cell data can be mapped with scArches (single-cell architecture surgery), a saved reference model has to be loaded, and that model must have been trained with scvi-tools. Which loader to call depends on the goal. The scArches reference in the scvi-tools skill of Anthropic's bio-research plugin uses `scvi.model.SCANVI.load` when labels are to be transferred to the query, and `scvi.model.SCVI.load` otherwise.

```python
# Label transfer
reference_model = scvi.model.SCANVI.load("reference_scanvi_model/")

# Query mapping with SCVI
reference_model = scvi.model.SCVI.load("reference_model/")
```